**Losing the cache whenever a question gets harder**

A spreadsheet assistant built on Claude Sonnet 5.5 holds long conversations and relies on the prompt cache to reuse earlier context. To handle tricky formulas, the developer's code raises the top-level `effort` value for that request. Every such switch wipes out the cache benefit.

That is expected: on Claude Sonnet 5.5, altering top-level `effort` (the setting for how much the model thinks) between requests invalidates the prompt cache. The fitting feature is per-message effort, which is in beta on the Claude API. It changes the level partway through a conversation through a per-message `output_config.effort` and leaves the cache intact.

Per-message effort changes require adaptive thinking. If the assistant sends `thinking: {"type": "between_tools"}`, the setting that skips up-front thinking, a per-message change to a different level returns a 400 error, so this developer should use adaptive thinking.